Dana runs recruiting operations at a software company that has just switched background check providers. The same week, the company's counsel revised the wording employees sign when they accept severance. Dana asks where each update goes.

Both belong in the practice profile, the saved settings of the employment-legal plugin in Anthropic's anthropics/claude-for-legal repository, but in different groups. The hiring review settings cover the offer letter template, restrictive covenants posture, background check vendor and standard at-will language, so the new provider is entered there. The termination review settings cover the severance framework, release language, final pay timing rules per state and high-risk flags, so the revised wording goes under release language.

The `/employment-legal:customize` skill lists both groups with their current values. It tells Claude to handle one change at a time, so Dana's two updates are made in turn.